Anthropic's HIPAA Implementation Guide, found at trust.anthropic.com/resources, sets out the requirements for HIPAA readiness, the features it covers, and the points to confirm with an Anthropic account representative. It is useful ahead of time on Claude Platform on AWS because enabling HIPAA readiness there is permanent and an administrator can't disable it. Before enabling, also check the feature eligibility table and the list of what HIPAA readiness does not cover.